A script can tell that Claude Code spawned it through the Bash tool, the PowerShell tool, the Monitor tool, a hook command, or a status line command by looking at its environment. In all of those cases, Claude Code sets `CLAUDE_CODE_CHILD_SESSION` to `1`, from v2.1.172 onward. The check doesn't work from inside a stdio MCP server (Model Context Protocol server) subprocess, since Claude Code leaves the variable unset there.

```bash
if [ "$CLAUDE_CODE_CHILD_SESSION" = "1" ]; then
  echo "spawned by Claude Code"
fi
```